A logistics company runs route-planning tools on the Claude API, and its teams create new workspaces every few weeks. The platform lead keeps a wiki checklist of data settings for each new workspace, and people regularly skip lines on it.

Enterprise Frontier Safeguards (EFS), in beta on Claude Platform, can replace that checklist with an organization-wide policy for new workspaces. The lead selects the settings once, and new workspaces then use EFS controls. EFS covers every request to every model in a workspace where it is turned on.

The policy is optional. It is the fourth of five setup parts in the Claude Console, after getting access, adding cloud resources and turning on EFS for a workspace, and before checking the setup. The lead finds it on the Data retention page by selecting **Organization** and looking for **Policy for new workspaces**.